The HTTP client is the final stop for an outgoing Anthropic SDK request, whether it is the default one or a replacement you supply. Middleware, your code that runs around each request, sits ahead of it. A request arrives at the HTTP client only once every middleware has run its "before" code, so a custom client doesn't bypass any of them. In Python:

```python
from anthropic import Anthropic

def logging_middleware(request, call_next):
    print(f"-> {request.method} {request.url}")  # runs before my_http_client sends
    return call_next(request)

# my_http_client is the HTTP client you supply
client = Anthropic(middleware=[logging_middleware], http_client=my_http_client)
```